**Why is a code artifact missing from the message's `artifacts` array?**

*I thought every artifact Claude makes in a claude.ai chat is listed under `artifacts` in the Compliance API messages response. One isn't. Can I find it and tie it back to the chat?*

Not every artifact is listed there. An artifact that Claude creates in a chat can instead be a code artifact, whose ID begins with `cart_`. Get chat messages leaves code artifacts out of the `artifacts` array, so walking the messages of your Claude Enterprise chats will not surface them there. A separate endpoint, List code artifacts, returns them. Its limitation affects your second question: List code artifacts does not identify which chat each code artifact came from.